A general contractor named Deshawn is weighing a run-down house. He might renovate and resell it, or renovate and keep it as a rental, and he wants to run the numbers for both while working in Claude, using the same tools he trusts on the BiggerPockets website.

The BiggerPockets plugin for Claude runs the deal calculators that investors use on BiggerPockets.com. It covers seven: buy-and-hold rental, BRRRR, fix-and-flip, wholesale, rehab estimate, mortgage payment, and the 70% rule. Deshawn can use the fix-and-flip and rehab estimate calculators for the resale plan, then the buy-and-hold rental calculator for the alternative.

One condition applies before he starts. The calculators require BiggerPockets Pro or an active free Pro trial, so a basic membership alone does not give him access. He connects by signing in with his BiggerPockets account.